**Must I rename my class to change a tool's name in the Anthropic Java SDK?**

*As far as I know, the tool name is locked to the class name. I'd rather keep my Java naming as it is.*

The class name is only the default. When you pass a tool class to `addTool()` on the beta `MessageCreateParams` builder, the Anthropic Java SDK takes the simple name of the class and converts it to snake case, so `GetWeather` becomes `get_weather`. Annotate the class with `@JsonTypeName` to set another name, and the SDK uses your value as written.

The tool's name is what Claude's tool calls carry and what `BetaToolUseBlock.name()` returns. If your code dispatches on that string, compare against the `@JsonTypeName` value once you add the annotation.